A developer of a real-estate brokerage dashboard forecasts output cost by measuring the bullet points displayed on screen. Her number is far below the output figures in Anthropic's legal summarization estimate, and she suspects a mistake.

The gap can come from what is being counted. Anthropic's figure for output tokens per summary includes thinking, meaning the model's reasoning, along with the summary text. The estimate allows 6,200 output tokens for each sublease summary on Claude Opus 5.5 and 3,100 on Claude Haiku 5.5. Across 1,000 summaries, those counts give $124.00 USD on Claude Opus 5.5 at $20.00 USD per million output tokens. They give $7.75 USD on Claude Haiku 5.5 at $2.50 USD per million, its rate for prompts over 100,000 tokens. For her own forecast, she should summarize a few of her documents and use each response's token counts.